`actor` is the grouping that produces per-user Claude Code cost from the cost endpoint of the Usage and Cost Analytics API, which is in beta. It is paired with a product filter:

```text
products[]=claude_code&group_by[]=actor
```

A second option on Claude Platform is the Claude Code Analytics API. It supplies estimated costs for each user and reports productivity metrics as well.